**A browser use request went through. Is it covered under HIPAA readiness?**

*I'd understood that the Claude API errors out on anything HIPAA readiness doesn't cover, so a successful `browser` call means it's covered?*

That inference fails here. The browser use tool (`/v1/messages` with the `browser` toolset) is not covered under HIPAA readiness, and requests that include it are not blocked. With HIPAA readiness enabled, keep protected health information (PHI) away from this tool.

Zero data retention is a different answer. In the Messages API, browser use is eligible for Legacy ZDR and for Enterprise Frontier Safeguards ZDR (in beta). It is a client-side tool, so Anthropic doesn't run the browser actions or retain page content beyond standard API handling. For a Covered Model (30-day retention by default), Legacy ZDR eligibility depends on your organization qualifying.